**Q: We only bumped Electron and left the Zoom Meeting SDK wrapper alone, so I figured we could skip rebuilding and testing this time. Is that fine?**

It isn't, according to the Zoom plugin's version-drift guide for the Electron Meeting SDK, part of the anthropics/knowledge-work-plugins repository. The third step of its control strategy is to "Rebuild and smoke test on every runtime change", and an Electron bump is a runtime change whether or not the wrapper package moved. The same guide lists Electron runtime upgrades as a drift vector in their own right, separate from Meeting SDK wrapper package updates. After the Electron upgrade, rebuild the integration and run a smoke test, a quick check that its basic functions still work.